An analyst preparing slides for a retail operations meeting needs real numbers on how much work a supplier-facing assistant can take off a review team. Anthropic's case study on Lotte Homeshopping, a Korean home shopping operator, supplies two. Moni, the company's AI assistant powered by Claude, processed an average of 53 partner questions daily. It also reduced the inquiries that partners sent to quality assurance (QA) staff by 30-40%. The first figure counts questions handled through Moni, while the second measures the drop in questions reaching human QA staff. Both are results reported in Anthropic's case study, so the analyst should attribute them to it and to Lotte Homeshopping's own deployment.